**What the CoinDesk Data & Indices Connector covers**

The CoinDesk Data & Indices Connector, according to its Claude marketplace listing, gives access to five broad categories of digital asset data: regulated indices, benchmarks, spot prices, futures and options. The listing says that this coverage runs across leading exchanges. It also names four specific kinds of data that are included, which are funding rates, open interest, orderbook depth and trade history.